**I found INC-2035 in anthropics/oncall-kit, with a `runner-orphans` alert and an engineer named Mel Ortiz. Is that a real outage someone had?**

No. In the GitHub repository anthropics/oncall-kit, the file `test-fixtures/corpus/threads/INC-2035.md` is a fictional test fixture, and its title says so:

```
# INC-2035 — 2026-07-02 (FICTIONAL — test fixture)
```

The file is a made-up incident thread. It opens with alerts-bot reporting `runner-orphans` firing at 08:10. Mel Ortiz then investigates, gives the root cause as "orphaned agents accumulating", records the fix as "reaped; teardown fix", and resolves the incident at +13m with metrics back to baseline. The person, the date and the incident details are sample data, and none of them describes a real incident.